If your other infrastructure already changes only after someone reviews the code, reads the plan, and applies it, Claude Platform resources can join that process. Describe them in Terraform files, and each modification takes the familiar route from review to `terraform plan` to `terraform apply`. The tool that makes this possible is the Anthropic Terraform provider, which is a beta release whose resource types and their arguments may still change.